**Troubleshooting: a long session ended for good on a self-hosted Managed Agents server on Kubernetes**

*Symptom.* A session on a self-hosted Claude Managed Agents server ran for a long time, accumulated a lot of data and then ended permanently.

*Candidates.* Two session size settings can do this: `limits.max_event_read_bytes` and `limits.max_model_request_bytes`. Check whether anyone changed either one. A custom value should never be smaller than 1 MiB.

*If the thread's events grew too large.* The server refuses to hold more of one thread's events in memory than `limits.max_event_read_bytes` allows, and the session ends on the turn that reads past it. Left at `0`, the setting follows the container's memory limit, so read the `event read limit` line in the startup log to learn the real figure. For future sessions on Kubernetes, increase the Helm chart's `server.resources.limits.memory` above its 6 GiB default. Increase `server.goMemLimit` as well if you set it, then apply the change.

*If the model call grew too large.* `limits.max_model_request_bytes` allows 64 MiB (`67108864` bytes) of messages per call by default. Before it ends a session, the server removes images and PDFs and then summarizes. Only raise this limit if your model gateway accepts bigger calls.

*A separate control, measured in tokens.* `compaction.triggers` decides the context size at which a turn compacts its history. It lives only in the settings file, which on Kubernetes is the chart's `server.config` value, and is keyed by model ID. Each model compacts at about 90% of its context window by default. A trigger can be no lower than `50000`, and every model listed has to support compaction.